Enterprise Frontier Safeguards (EFS), in beta on Claude Models on Google Cloud (Anthropic managed), involves three kinds of people. A cloud admin runs a setup file from the Claude Console that creates the Google Cloud Storage bucket and a key and gives Anthropic access. An Organization Admin works in the Claude Console to connect the bucket, turn on EFS for each workspace and attach any key. Your reviewers review Safety Cases after setup.